**Is writing stream-handling code the only way to see what my Claude Managed Agents session is up to? I'd love to just look at it in a browser.**

You can watch it in the Console. Open the session, meaning the running agent instance, under Sessions, and you'll see every event, tool call, and token count live as the run proceeds. Code that calls `client.beta.sessions.events.stream` in the Python SDK tails that same event stream.

Each session's trace has its own address:

```text
https://platform.claude.com/sessions/{session_id}
```

Replace `{session_id}` with your session's ID. The Claude Cookbook data analyst example puts this link in the error it raises when a session terminates before going idle.